`policy-diff` is a skill in the regulatory-legal plugin of Anthropic's claude-for-legal repository. After Claude has extracted the discrete requirements from a changed regulation, the skill has it ask which policy in the indexed policy library is closest to each one. The answer falls into one of three categories. A direct hit means the policy explicitly covers the topic. An indirect hit means the policy covers a related topic and the requirement is a new sub-issue. No match means no policy addresses it, and the gap is "policy doesn't exist".